**Reference routing in debug-zoom-integration**

The debug-zoom-integration skill of the partner-built Zoom plugin for Claude, kept in the GitHub repository anthropics/knowledge-work-plugins, routes to seven Zoom reference areas while a broken integration is being debugged. Its "Reference Routing" list names them in this order:

- oauth
- rest-api
- webhooks
- meeting-sdk
- video-sdk
- rtms
- zoom-mcp